Kwame, a technical writer, is taking notes during an agent workshop so that he can brief his team afterwards. He wants the words in his notes to be the product's real terms and not loose substitutes such as "chat" or "helper bot".

The CLAUDE.md of "Ship Your First Managed Agent" (anthropics/cwc-workshops) covers this in its rules. When Claude Code explains things, it is told to use the exact names of the Claude Managed Agents platform:

- agents
- environments
- sessions
- events
- skills
- custom tools
- multiagent
- threads
- memory stores
- session outputs

The person in the workshop is there to learn Claude Managed Agents, and each part ends with Claude Code naming the Managed Agents concept that it used. Part 2 of the workshop, for example, adds multiagent and shows three threads working in parallel, and Part 3 adds memory stores.